**Same `configs` value, two browser driver classes: one accepts it, the other is a configuration error. How can that be?**

Validity depends on the class receiving the setting. In the beta browser toolset of Anthropic's Python and TypeScript SDKs, a member is one browser action, and `configs` enables or disables members. Take `{"read_console": {"enabled": True}}`. It's valid when the class implements `read_console`, and it's also valid when the class overrides `execute`, because the SDK then counts every member as implemented. A class that does neither gets a configuration error.

Compare your two classes on those points. The failing one most likely lacks the member and has no `execute` override, so implement the member or drop it from `configs`.